**Do I hand Claude my question as a bare string in Python, or does it need some wrapper?**

It needs a small wrapper. The Anthropic Python SDK sends requests through `client.messages.create`, and the question travels in the `messages` argument. That argument is a list of dictionaries, each with two keys: `role` says who is speaking, and `content` holds what was said. For one question, the list has a single entry whose role is `"user"`. The call below also names the model and sets `max_tokens`:

```python
import anthropic

client = anthropic.Anthropic()
response = client.messages.create(
    model="claude-opus-5-6",
    max_tokens=16000,
    messages=[{"role": "user", "content": "What is the capital of France?"}],
)
```